Halfway through a wedding-planning itinerary, claude-sonnet-5 refuses, the backup model steps in, and then that model pauses at `max_tokens`. The developer's first instinct is to put the backup model's name in `model` for the next request, since it was the one writing.

That edit is wrong. The app's Claude API requests use server-side fallback, set through `fallbacks`, together with Resumable Messages (beta, header `resumption-2026-10-08`), which continues a paused turn with a token. To resume a paused turn, the request keeps `model` and `fallbacks` the same. The model that paused continues the turn, even if it is the fallback model.

Here `model` stays `claude-sonnet-5`, `fallbacks` is unchanged, and the backup model picks the itinerary up again. The resuming request itself does not fall back if it is refused.